**`rbac_role_grant_updated`**

`rbac_role_grant_updated` is a Claude Compliance API activity type that records an admin requesting a capability grant for an RBAC (role-based access control) custom role, or removing that grant. The activity captures only the admin's change to the role. It does not say whether the grant is currently in effect on the role, because that status is reported separately. The type is accepted by the `activity_types[]` filter of `GET /v1/compliance/activities`.

```
GET /v1/compliance/activities?activity_types[]=rbac_role_grant_updated
```